A senior developer at a payments startup fears two bad outcomes from more capable coding agents: one that charges ahead on a pricing change it should have questioned, or one that makes her job disappear.

Trend 4 of Anthropic's 2026 Agentic Coding Trends Report, "Human oversight scales through intelligent collaboration," speaks to both. It says that perhaps the most valuable capability developments in 2026 will be agents learning when to ask for help instead of blindly attempting every task. It predicts that sophisticated agents will recognize situations needing human judgment, flag areas of uncertainty, and elevate decisions with potential business impact, with humans stepping in only when required. As for her job, the report states: "This isn't about removing humans from the process—it's about making human attention count where it matters most."